**Q: Windows install command for Claude Code? Also not sure which shell I have open.**

Check your prompt first. PowerShell shows `PS C:\`, while CMD shows `C:\` without the `PS`. Each shell has its own native install command for Claude Code.

In PowerShell, run:

```powershell
irm https://claude.ai/install.ps1 | iex
```

In CMD, run:

```batch
curl -fsSL https://claude.ai/install.cmd -o install.cmd && install.cmd && del install.cmd
```

Match the command to the shell, because running the wrong one produces an error. No progress is displayed during the download. Once the installer is done, open a new terminal window and confirm the result with `claude --version`. If you work inside WSL, use the command for macOS, Linux, and WSL instead: `curl -fsSL https://claude.ai/install.sh | bash`.